The budget check in Claude Managed Agents runs as a gate in front of each model request: if consumed list cost (spend at public list rates) has reached the session's cap, the thread pauses. A request that crosses the cap is allowed to complete, so the final cost can exceed the cap by at most one model request per running thread. With async tools, scripts and calls still open at the cap can continue and push cost further. The budget bounds new work and does not stop at an exact amount.